**Q: Coming from databases, I'm used to compare-and-swap. Is there an equivalent when editing an agent's memory?**

Yes. Memory updates in Claude Managed Agents (memory stores are in beta) support optimistic concurrency through the `precondition` parameter. You supply the `content_sha256` hash of the content you read, and the update goes through only if the stored hash still equals it. That keeps your edit from overwriting a write that landed in the meantime. In Python, with `mem` as the memory you read and `store` as its memory store:

```python
client.beta.memory_stores.memories.update(
    memory_id=mem.id,
    memory_store_id=store.id,
    content="CORRECTED: Always use 2-space indentation.",
    precondition={"type": "content_sha256", "content_sha256": mem.content_sha256},
)
```

Should the hashes differ, read the memory again and retry from the fresh state.